JSON Schema compliance for Claude's tool inputs is something Claude Platform can enforce. A tool input is the data that Claude passes when it calls one of the developer's tools, and the schema describes the shape that this data should have. Code that receives those inputs and depends on their shape is the place where enforcement matters. The feature that provides the enforcement is called strict tool use.